**Two things I need from the Claude Agent SDK: run my own code at certain moments while the agent works, and split off narrow jobs to helpers. Possible?**

Yes on both counts, through two separate Claude Code capabilities that the Claude Agent SDK makes available. For the first, use hooks: a hook is custom code that executes at key points in the agent lifecycle. For the second, use subagents: these are specialized agents that get spawned to handle a focused subtask. A simple way to keep them apart is to ask what should be doing the work. When it is code you wrote that has to run at a particular point in the agent's lifecycle, that is a hook. When it is another agent concentrating on one piece of the larger job, that is a subagent.